The operations lead of a car-wash franchise wants a monthly cost estimate for two assistant features. One has Claude run Python over each site's ticket data, for about 2,000 hours a month. The other has Claude look up competitors' prices online and compute averages.

Both rely on the Claude API's code execution tool (`code_execution_20260120`), which runs code in a sandboxed container on Anthropic's infrastructure. Each organization gets 1,550 free hours per month, and further use costs $0.05 per hour. The ticket analysis goes 450 hours past the allowance, which comes to $22.50 a month for code execution. The allowance belongs to the organization, so other apps in that organization draw on the same 1,550 hours.

The competitor feature adds no code execution charge, because code execution is free when used with the web search or web fetch tools.